How long should a first checklist be? A developer at a climbing-gym chain is asking an agent for a membership-churn spreadsheet and has only the task description to go on.

For a `user.define_outcome` event in Claude Managed Agents (beta, `managed-agents-2026-04-01`), a starter rubric, the Markdown list that the grader scores, should have 5-10 concrete criteria. Together they cover the artifact's format, its required content and its quality floor. With the Python SDK and an existing `session`:

```python
# Starter rubric: tune it
RUBRIC_MD = """
## Format
- File is .xlsx
- One sheet per gym
## Required content
- Monthly cancellations for 12 months
- A churn-rate column
## Quality floor
- No formula errors
- Totals match their rows
"""

client.beta.sessions.events.send(
    session_id=session.id,
    events=[{
        "type": "user.define_outcome",
        "description": "Build a membership-churn workbook in .xlsx",
        "rubric": {"type": "text", "content": RUBRIC_MD},
    }],
)
```

Six criteria, two per area, fall within that range.